Moving the Claude Agent SDK hosting cookbook's agent from local Docker to a cluster does not call for a different agent image: the one built from `hosting/Dockerfile` in Tier 1 is reused as is. The cookbook sums this up as "Same image, different machinery". A single container or a Modal sandbox is replaced by a gateway that assigns a separate pod to every session, with the cluster controlling each pod's network reach. This arrangement is the cookbook's Tier 3, its Kubernetes tier.